Developers on API accounts who receive summaries of Claude's thinking saw a change announced on Dec 21, 2026: those summaries are no longer streamed on two models. The models are Claude Opus 5.6 and Claude Sonnet 5.6. Anthropic published the announcement in its changelog on claude.com, under the title "Thinking summaries no longer stream on Claude Opus 5.6 and Claude Sonnet 5.6".